# The five stages of an action in the email-agent demo

The email-agent demo in Anthropic's `claude-agent-sdk-demos` repository describes a feature called actions: specific operations that a user runs with one click in the chat interface. Its Actions Specification (v2), whose examples are written in TypeScript, separates a *template*, which holds a parameter schema and a handler function, from an *action instance*, which is a template filled in with concrete parameters by the chat agent.

Every action moves through five stages:

1. The agent creates an action instance.
2. The frontend renders action buttons.
3. The user clicks an action.
4. The backend executes it.
5. The result is displayed in the chat.

The first stage begins during ordinary conversation, when the agent identifies a specific need. A user might say, "I need to follow up on the ACME Corp invoice payment." The agent searches the emails and finds that Invoice #2024-001 is 15 days overdue. It then creates instances through a special format in its chat response. This format is given as a conceptual picture of the agent's internal process:

```typescript
{
  type: "actions",
  actions: [ /* action instances */ ]
}
```

The second stage uses a different message type. The server delivers the instances to the client over WebSocket, and the frontend turns them into interactive buttons:

```typescript
{
  type: "action_instances",
  actions: ActionInstance[],
  sessionId: string
}
```

The two names are easy to confuse. `"actions"` is the type in the agent's chat response, while `"action_instances"` is the type of the server-to-client message.

After the click and the backend execution, the cycle closes in the conversation where it started. The outcome appears as a new chat message, and the UI updates accordingly.